**What's actually in the IAM reference for the Google Cloud offering that Anthropic operates? Just a list of roles?**

Roles are one of three subjects. The reference titled "IAM permissions for Claude Models on Google Cloud (Anthropic managed)" lets you look up permissions, roles, and audit log types. It applies to the offering in which Anthropic runs the Claude API for your Google Cloud project, where these roles grant access:

- `roles/claude.admin`
- `roles/claude.user`
- `roles/claude.viewer`

Claude Models on Google Cloud (Google managed), where Google operates Claude as part of Agent Platform, uses Agent Platform IAM roles instead. You grant access to each offering separately, through its own roles.